**Q: Are PR Steward's defaults hard-coded rules? I maintain a repository and want different behavior for the whole team.**

They aren't hard-coded rules. PR Steward, the agent that works on GitHub pull requests, starts from default instructions covering failing checks, review comments and the base branch. Those defaults are instructions given to Claude, so read them as a description of what PR Steward aims to do.

To change them for your team, save your own instructions in the repository at this path:

```text
.claude/skills/steward/SKILL.md
```

The file applies to everyone's pull requests in that repository. It can change most of the defaults, though not all of them.